**Tracing one tool call across several events in Rust (Managed Agents)**

Following a custom tool call through a Claude Managed Agents (beta) stream means matching later events back to it, and the linking field changes name along the way. On the `AgentCustomToolUse` event, the Rust SDK exposes the ID as `call.id`. When the server echoes your allow-or-deny answer in `UserToolConfirmation`, the ID appears as `tool_use_id` and the answer as `result`. Once a result exists, the `UserCustomToolResult` event gives the ID under a longer name, `custom_tool_use_id`.